An amateur astronomy club wants an agent to stack telescope photos. The first thing the job does is install an image-processing library, and the volunteer developer has begun guessing which download addresses to add to the sandbox's allow list.

Claude Managed Agents has a dedicated setting for this. The environment config describes the sandbox where the agent's tools run, and under `limited` networking, the preferred choice, it allows only what the job needs. A job that installs packages needs this in the environment's networking settings:

```
allow_package_managers: true
```

Installing a library is not a reason to switch to `unrestricted`, which is meant for agents that must reach hosts that can't be listed in advance. MCP servers have their own allowance, `allow_mcp_servers: true` or their domains in `allowed_hosts`, and sites for the web tools also go in `allowed_hosts`.